**Cowork + Claude Science: how do I point it at our lab cluster instead of my laptop?**

You connect the machine over SSH from the Claude desktop app. Open **Science** in the sidebar, find **Remote compute**, and click **Add compute**. Choose a server or cluster from the list, or add a new one to reach over SSH. Next, select **Start new task**, and finish by sending the message. These steps are for members whose organization runs Claude Science (beta) in Cowork, such as one with zero data retention for Claude Code, or a Team or Enterprise organization that has left **Chat and Cowork unified** off. In Cowork, Claude Science needs desktop app version 19.28495.1 or later.